**Moving a product's prompts from another LLM to Claude**

Suppose a team built its product on a large language model (LLM) other than Claude, and its prompts were all written with that other model in mind. When the team decides to move the product to Claude, it needs to work out how those prompts should change. Anthropic offers an automatic route for this job. Prompts originally authored for other AI models can be adapted by the prompt improver, a feature the team will find in the Claude Console.